**How a resource ends up created twice**

A duplicate resource can result from a provider change to the `id` format: `Read` can't find the existing resource, Terraform drops it from state, and it gets created again. Broken `import` blocks and runbooks have a related cause, a change to the import ID format. The Anthropic Terraform provider's REVIEW.md names both outcomes and places them in its class of breaks where existing state no longer reads, or reads as something else.